Whether a connected security or compliance tool can receive Claude conversation content depends on which Anthropic product the organization uses. A Claude Enterprise organization can make conversation content available along with activity events, provided its Primary Owner has enabled the API and the tool is connected. A Claude Platform account makes activity events available and nothing more. Anthropic's changelog states this distinction for the Claude Compliance API, which integrates with over 100 tools.